**Which Activity Feed fields identify a compromised Admin API key? One query or more?**

Two queries against the Compliance API Activity Feed, each narrowed in your own client.

For the key's Compliance API calls:

```
GET /v1/compliance/activities?activity_types[]=compliance_api_accessed
```

Keep activities where `actor.type` is `api_actor` and `actor.api_key_id` matches the key. Some Compliance API calls, even successful ones, leave no activity, so this list can be incomplete.

For the key's Admin API calls, which are recorded under other activity types, drop the filter:

```
GET /v1/compliance/activities
```

Keep activities where `actor.type` is `admin_api_key_actor` and `actor.admin_api_key_id` matches. The same key's `admin_api_key_id` and `api_key_id` have different prefixes, so don't reuse one value for both comparisons.